Deleting a summary in Zoom is done through the API named Delete a meeting or webinar summary. It is the sole API attached to two classic OAuth scopes in the Zoom Meeting group of `classic-scopes.md`, the reference kept by the Zoom plugin in anthropics/knowledge-work-plugins. The scope worded "View and manage your meeting summaries" is `meeting_summary:write`, and the one worded "View and manage all user meeting summaries" is `meeting_summary:write:admin`.